**`previous_review_id` and `previous_finding_ids` as a continuity assertion**

`previous_review_id` and `previous_finding_ids` are fields in the follow-up reply of the Claude Cookbook scheduled repository reviewer, a Python Claude Agent SDK recipe. Together they carry the continuity assertion, meaning the check that a resumed run really remembered the earlier review. If the reviewer carried that review forward, the fields hold the first run's review id and finding ids. If it started over, the fields show that instead, and the log line for that run reveals it.